**Defining a coordinator and specialists in Terraform**

One coordinator agent and two specialists make up the team that a ready-made Claude Managed Agents configuration from Anthropic creates. A user can copy that configuration and run it with the Anthropic Terraform provider after setting up a workspace API key or profile. It appears among the Managed Agents examples in the repository anthropics/terraform-provider-anthropic under the name `multi-agent-team`.